A web developer has been asked to match a landing page to a slide deck that a colleague styled with Forest Canopy, a theme in the theme-factory skill of Anthropic's anthropics/skills repository. Guessing the greens by eye gives shades that are slightly off, so he needs the exact values and the job of each one.

The Forest Canopy palette has four colors:

- Forest Green, `#2d4a2b`, is the primary dark green.
- Sage, `#7d8471`, is a muted green accent.
- Olive, `#a4ac86`, is the light accent color.
- Ivory, `#faf9f6`, is for backgrounds and text.

Since each color comes with a stated role, he can copy the assignments along with the hex codes. He makes `#2d4a2b` the main color, keeps `#7d8471` and `#a4ac86` for accents, and uses `#faf9f6` for backgrounds and text.